On the same morning, a commercial lawyer receives two data agreements: one drafted by a large customer, and one his company is about to send to a new supplier. He assumes the same checklist fits both. The dpa-review skill in Anthropic's privacy-legal plugin (anthropics/claude-for-legal) says otherwise: Data Processing Agreements (DPAs) come in two flavors, and the review is nearly opposite for each. When a customer sends its DPA, the organization is defending its operational flexibility. When the organization sends a DPA to a vendor, it is protecting its own data and its customers' data. Both reviews draw on one playbook, kept in `~/.claude/plugins/config/claude-for-legal/privacy-legal/CLAUDE.md`, but they read it from opposite rows. His two agreements therefore get judged against different positions from the same file.